**Q: What is `BetaManagedAgentsModel.of(...)` doing in my teammate's Java code? He's creating a Claude Managed Agents agent and I expected a bare model string there.**

That wrapper is how the model ID is supplied when you define an agent with the Java SDK. `AgentCreateParams.builder()` collects the name, the model, the system prompt and the tools, and the finished params go to `client.beta().agents().create(...)` in the beta namespace. The ID, here `claude-opus-5-6`, goes inside `BetaManagedAgentsModel.of(...)`, and the result is passed to `.model(...)`.

```java
var agent = client.beta().agents().create(AgentCreateParams.builder()
    .name("Coding Assistant")
    .model(BetaManagedAgentsModel.of("claude-opus-5-6"))
    .system("You are a helpful coding assistant.")
    .addTool(toolset)
    .build());
```

Here `toolset` stands for an agent toolset built beforehand with `BetaManagedAgentsAgentToolset20260401Params.builder()`.